**Which exception should my Python handler catch when Claude refuses a request? My `try/except` block never fires.**

There isn't one to catch. The Claude API reports a refusal (a request the model declined) as a normal HTTP 200 response whose `stop_reason` is `refusal`, so nothing is raised. If the refusal arrives before any output, the `content` array is empty, and code that goes straight to the first item has nothing to read. Test `stop_reason` first and read `content` only afterwards:

```python
if response.stop_reason == "refusal":
    print("The request was declined.")
else:
    print(response.content)
```

In this Python snippet, `response` is the message that the Claude API returned.